Customer-managed encryption keys (CMEK) have a different scope in each Claude product. On Claude Enterprise, CMEK covers the whole organization, and only one key can be added. On Claude Platform, a key such as a Google Cloud KMS key is added first and then attached to a workspace in a separate step.